**Q: Are message threads and token-threshold compaction compatible? We also use async tools, if that matters.**

It matters. A message thread (Messages API, beta header `message-threads-2026-08-12`) can send the `compact_20260112` edit, which is compaction at a token threshold, but in just one allowed form. The Compaction at a token threshold page at `https://platform.claude.com/docs/en/build-with-claude/compaction-threshold.md` specifies that form.

Async tools add a further limit. When an async tool call is still running at a `compaction` block, you have to set the thread aside. Send the full conversation without `thread`, while still sending the `compact_20260112` edit. You can begin another thread once a later `compaction` block has a summary and no call is running at it.